`pending` is the state of a remote session in the Claude Compliance API while it is still being provisioned. Remote sessions are the ones that run in the cloud. A session in this state has no transcript yet, so its messages endpoint returns 404 until the session starts. That 404 does not mean the session was deleted.